**From a Zoom frame to pixels in Qt, GTK, SDL or OpenGL**

Drawing Zoom video with Qt, GTK, SDL or OpenGL on Linux starts with an RGB buffer, and producing one takes the frame's dimensions and its three YUV planes. The Zoom plugin's Linux Video SDK guide (Anthropic's knowledge-work-plugins repository) finishes its `onRawDataFrameReceived` handler like this:

```cpp
unsigned char* rgbBuffer = ConvertYUVToRGB(yBuffer, uBuffer, vBuffer, width, height);
RenderFrame(rgbBuffer, width, height);
```

Width and height come from `GetStreamWidth()` and `GetStreamHeight()`. The planes come from `GetYBuffer()`, `GetUBuffer()` and `GetVBuffer()`. All five are methods of the `YUVRawDataI420` object that the callback receives.